A museum curator reads an IT announcement saying that Box is now available in Claude Desktop, and she wants Claude to look through her exhibition loan files. She hasn't done anything in the app yet and wonders whether it works automatically.

One step remains, and it is hers. After an admin adds the Box server for Claude Desktop on third-party inference, each user connects individually:

1. Open **Plugins** in Claude Desktop.
2. Find the Box entry under **From your organization** and click **Add** next to it.
3. Sign in to Box in the browser.

In organizations with both Mac and Windows devices, the entry may be named `Box-macOS` or `Box-Windows`. Whatever Claude reads from Box becomes part of the conversation, which goes to the museum's inference provider.